**Q: Before I hand a team lead delegated smart reports access in Claude Enterprise, I'd like to know what it looks like from their side. Do they get the full Analytics area?**

They don't. A delegate, someone allowed to run smart reports for an assigned scope, sees only **Smart Reports** when they open **Analytics**. Their list is titled **Your reports**, and it holds only the reports they ran.

When they click "New report," the **People in scope** menu shows just the groups, departments, or cost centers you assigned to them. Everything assigned starts out selected, and they can narrow it. If you assigned three groups, for example, all three are selected initially, and the delegate can deselect two to report on one.